A skill name can collide with one that the Claude Plugins API never shows. For a Plugin in a Claude Enterprise organization's library marketplace, uploading a version that introduces a skill named the same as an unlisted organization skill gets the upload rejected. The response identifies the clashing name in `details.skill_name`. Create Plugin Version (`POST /v1/organizations/plugins/{plugin_id}/versions`) reports this case as status 409 with the `error_code` `skill_name_taken`. Claude Platform (Claude Console) organizations and those with HIPAA readiness enabled have no access to the API.